# Troubleshooting: a file returned by a Claude connector tool doesn't arrive

These checks apply to MCP servers that return files to Claude through download targets in the experimental `io.modelcontextprotocol/files` extension. A target is the object in the result's `_meta` that gives a file's `name`, `size`, `url` and related fields.

**The file is missing, or the result was replaced with an error.** Search the rest of the result for a copy of the link. Any of these can trigger the problem: the URL itself, its query string, a long value from the query string, a token from its path, a header's value, or another signed link to your storage. Remove them, and keep the URL only in the target.

**The download fails and `url` points at your API.** A redirect fails the download, because the address has to respond with the file itself. Have your server make the request with redirect following turned off, read the `Location` header, and list that storage address, which must be on an approved host. Following the redirect yourself can spend a single-use URL. Your server still has to confirm that the user can read the file before it creates the URL.

**The download fails although the address serves the file.** Compare the served bytes with the target. `size` must be exact, and a `digest`, when present, must be the whole file's SHA-256 in unpadded base64url. A mismatch in either one fails the download. Confirm as well that `mimeType` is the file's real type.

**Timing is in doubt.** Verify that the file was ready to fetch before the tool listed it, and that nothing changes it while the URL is valid. Give the URL a lifetime of about an hour, and allow more than one `GET` where your storage supports that.